**While testing our Linked billing flow I clicked "Link and authorize," but no "you're linked" email showed up. Doesn't approving send it?**

Approval alone doesn't. In Linked billing, the Claude API beta that bills your app's usage to a customer's Claude organization, the linking email depends on the code exchange, the step your back end performs after the customer approves. The email to the customer's Admin and Billing members is sent when your back end exchanges the code. No email goes out if the customer approves but your back end never exchanges the code, or if the customer approves again while still linked. Check those two cases first. If neither fits, note that some organizations get no emails and Anthropic doesn't guarantee delivery.